A contractor named Lena is writing a thin HTTP wrapper so that a nonprofit can fetch individual messages that Anthropic sends to its organization. Her function signature forces callers to pass a version and a list of beta values, and she wonders whether both should be mandatory.

The wrapper targets Get Review Notice, `GET /v1/compliance/review/notices/{notice_id}`, a beta Compliance endpoint of the Claude API that reads one review notice. It accepts two headers, and both are optional: `anthropic-version`, a string, and `anthropic-beta`, an array of AnthropicBeta values. Lena can make both arguments optional. This request sends only the version header, along with the key:

```bash
curl https://api.anthropic.com/v1/compliance/review/notices/$NOTICE_ID \
    -H 'anthropic-version: 2026-10-21' \
    -H "Authorization: Bearer $ANTHROPIC_API_KEY"
```

An Admin API key with the `read:compliance_review_cases` scope can call the endpoint.